Staying on a 4.x model does not necessarily mean giving up multiple tool calls per turn on Claude Platform. An application pinned to `claude-haiku-4-5-20251001` or `claude-sonnet-4-6` can receive them, as can one pinned to `claude-opus-4-5-20251101`, `claude-opus-4-6`, `claude-opus-4-7` or `claude-opus-4-8`. These are the version 4.x models with support for the feature, which is named parallel tool use.